**Parallelization as a delegation pattern**

Parallelization is a pattern that works well for multiagent coordination in Claude Managed Agents (beta). The agent fans out independent subtasks so that they run simultaneously, then synthesizes the results. Searching multiple sources and analyzing separate files are typical cases. Multiagent coordination as a whole is best suited to complex tasks of two shapes: work across a variety of surfaces, or multiple well-scoped tasks that contribute to an overall goal.